**Decision guide: chat, agent or benchmark for a life scientist**

The Claude Academy course AI Fluency for Scientists (beta) describes different ways of putting AI to work on research.

Before any of them, settle two questions. The course advises planning how you will collaborate with an AI, and deciding which data you are comfortable sharing, before you give it your work.

Choose a chat when you want to steer. In a chat you direct every step, so the AI saves you time only while you are present.

Working agentically fits a task you want done without directing each step. It means handing over a whole workflow and then checking whether the result can be trusted. One example learners build in the course is an agent that tracks down new papers in their field and sends a weekly report. The course also has them set up a workspace where Claude already knows their research.

A personal benchmark answers a different question: is a new model better at my tasks? New models are released often, and their public scores reveal little about a particular scientist's work. The course therefore has learners build a five-task benchmark, which offers a repeatable check that takes minutes. It also asks them to decide ahead of time what they will do when a model turns out to be better.